**Why a shared header list can break memory store calls**

An HTTP client that attaches the same beta values to every Claude Managed Agents request can fail once it reaches memory stores. On the Claude API, this combination on `/v1/memory_stores` returns a `400` error:

```http
anthropic-beta: managed-agents-2026-04-01,agent-memory-2026-07-22
```

Beta headers tied to the same endpoint are not always combinable, and these two are such a case. The value to send depends on the platform. Memory store endpoints on Claude Managed Agents for Amazon Bedrock use `managed-agents-2026-04-01`, while on the Claude API that value is replaced by `agent-memory-2026-07-22`.